**Briefing: Claude Models on Google Cloud (Anthropic managed) at general availability**

**What was announced.** On October 22, 2026, Anthropic announced the general availability of Claude Models on Google Cloud (Anthropic managed). The offering gives Google Cloud customers the full set of Claude Platform features while they keep using Google Cloud IAM credentials, Google Cloud billing, and commitment retirement. Commitment retirement means that Claude usage counts against a commitment that the customer already holds with Google Cloud.

**Feature timing.** Customers of the Anthropic managed offering receive every Claude API feature. When a new feature or a beta goes live on the native Claude Platform, it ships on the Anthropic managed offering on the same day.

**Models at launch.** Four models were available when the offering became generally available:

- Claude Fable 5.1
- Claude Opus 5.5
- Claude Sonnet 5.5
- Claude Haiku 5.5

Anthropic said that new models ship on the Anthropic managed offering as they launch, so this list describes the lineup on the announcement date and not a fixed catalog.

**Endpoints at launch.** As of the October 22, 2026 announcement, the offering was available with two kinds of endpoints, US and Global.

**At a glance**

| Item | Status on October 22, 2026 |
|---|---|
| Availability | Generally available |
| Credentials | Google Cloud IAM |
| New features and betas | Ship the same day as on the native Claude Platform |
| Endpoints | US and Global |
| Models | Claude Fable 5.1, Opus 5.5, Sonnet 5.5, Haiku 5.5 |